**Q: Our MCP server exposes a huge number of tools and resources, and clients swallow the whole list at the start. Is anyone working on letting them load things gradually?**

That effort is called progressive discovery. The Model Context Protocol (MCP) roadmap of 2026-11-16 assigns it to the Core Primitives Working Group, which is still forming. It responds to repeated community feedback that servers need more options to guide clients through large sets of tools, resources and other primitives. The goal is to define what an experimental server-side discovery mechanism would look like, so that clients learn a server's tools and resources as they need them instead of ingesting the full catalog up front. It is also meant to have a defined interaction with the caching work under "HTTP-Native Transport Unification and Hardening." This is planned, experimental work and not a firm commitment.